Nadia runs operations for a web shop. Her automated deployment task has to know that it is targeting staging, which address the staging API lives at, and that debug output is on. She wonders how to hand those values to the coding agent in her workflow.

In the Claude Code Base Action, custom environment variables are supplied through the `settings` input. The value is JSON, and the variables sit inside an `"env"` object as name and value pairs. The README shows this step:

```yaml
- name: Run Claude Code with custom environment variables
  uses: anthropics/claude-code-base-action@beta
  with:
    prompt: "Deploy to staging environment"
    settings: |
      {
        "env": {
          "ENVIRONMENT": "staging",
          "API_URL": "https://api-staging.example.com",
          "DEBUG": "true"
        }
      }
    claude_args: '--allowedTools "Bash(git:*),Read,Glob,Grep"'
    anthropic_api_key: ${{ secrets.ANTHROPIC_API_KEY }}
```

Nadia swaps in her own API address and keeps the structure.